# Troubleshooting: Genuine Inference Hooks Requests Fail Signature Checks

**Symptom:** an AI security server for Inference hooks (Claude Enterprise only) rejects requests that Anthropic really sent. The signing scheme is Standard Webhooks, and the pattern of failures usually points to the cause.

**The headers seem to be missing behind a proxy.** Anthropic sends `webhook-id`, `webhook-timestamp` and `webhook-signature` in lowercase, but a proxy may deliver `Webhook-Id` instead. Match header names without regard to case.

**The HMAC never matches, although the JSON parses.** The signature is an HMAC-SHA256 over `{webhook-id}.{webhook-timestamp}.{raw body bytes}`. A framework that parses the body and serializes it again can change those bytes. Capture the body exactly as received and compute the HMAC over that.

**The header looks longer than one signature.** `webhook-signature` can hold several space-separated `v1,<base64>` values. Split it and accept the request when any one value equals yours, using a constant-time comparison.

**A test secret worked, and the real secret does not.** Check the decoder. The secret is the text after the `whsec_` prefix, in the standard base64 alphabet with `+` and `/`, which the header's signature uses too. A URL-safe decoder produces the wrong key bytes whenever the secret contains either character, and most secrets do. In Python:

```python
key = base64.b64decode(secret.removeprefix("whsec_"), validate=True)
```

**Failures cluster just after a rotation, then stop.** Rotating the secret is an immediate cutover, yet requests signed with the previous secret can keep arriving for about a minute, along with any that were already in flight. Load both secrets during the switchover and accept a signature from either.